With a launch date approaching, a grocery chain's product counsel needs to know which problems in an AI supplier's contract can wait and which stop the rollout. The vendor-ai-review skill in Anthropic's claude-for-legal repository (ai-governance-legal plugin) answers with four severity ratings, calibrated to the team's playbook of standard and fallback positions. 🟢 Aligned means at or better than the standard position. 🟡 Note means within fallback but worse than standard; it is flagged for awareness and is not a blocker. 🟠 Significant means outside the standard position but within fallback, and it needs a redline before signing. 🔴 Critical means outside fallback: deployment should not proceed without resolution, and the issue is escalated as the playbook in the plugin's CLAUDE.md directs. Counsel can therefore proceed past yellow items, mark up orange ones and escalate red ones.